**Self-test: predict the outcome of five Claude API requests that force a tool**

Forced tool use means setting the `tool_choice` type to `tool` (you name the tool) or `any` (Claude picks one), so that a call happens. Predict each result before reading the answer.

**1. Claude Sonnet 5.5, type `any`, no thinking configured.**
The result is a 400 error. Claude Sonnet 5.5 and 5.6 reject both forcing types regardless of thinking settings, as do Claude Opus 5.5 and 5.6, Claude Fable 5.1 and 5.2, and Claude Mythos 5.1 and 5.2. These models need an alternative to forced tool use; other models accept it.

**2. Claude Opus 5, type `tool`, with `thinking: {type: "enabled"}`.**
This returns an error. The model accepts forcing, but manual extended thinking can't be combined with it.

**3. Claude Opus 5, type `tool`, with adaptive thinking.**
The request works. Don't look for a `thinking` block, though: on a forced call Claude Opus 5 skips thinking.

**4. Claude Opus 5, type `any`, and a prompt that says "explain your plan before calling anything."**
The first block in the response is `tool_use`, with no explanation ahead of it, because the instruction doesn't override this behavior. Anthropic's testing suggests that the missing explanation doesn't reduce performance.

**5. A developer ports request 4 to Go and searches the SDK for `tool_choice`.**
The name to look for is `ToolChoice`, which the C# SDK uses as well. In the Java and PHP SDKs the same parameter is `toolChoice`.